After an acquisition, a subtitle-editing company must move its caption-cleanup service from the Claude API to Microsoft Foundry, and possibly to Google Cloud later. The developer opens a ticket titled "find the new model name for each provider", expecting a different string everywhere.

For Claude Opus 4.7 the ticket is short. One plain model ID, `claude-opus-4-7`, selects the model on five platforms:

- Claude API
- Microsoft Foundry
- Claude Platform on AWS
- Claude Models on Google Cloud (Google managed)
- Claude Models on Google Cloud (Anthropic managed)

The value in the service's model setting therefore stays `claude-opus-4-7` through both moves. The exception is Amazon Bedrock, which is listed separately from Claude Platform on AWS and uses prefixed IDs: `anthropic.claude-opus-4-7`, or `global.anthropic.claude-opus-4-7` on bedrock-runtime.